Fatima runs data imports for a museum catalog. The records Claude passes to her Go function vary in shape, and she would rather decode them into a map with her own logic than define a fixed struct.

The Anthropic Go SDK's `toolrunner` package allows this through the handler's input type. A handler is the function that executes a tool, and when its input is declared as `json.RawMessage` or `[]byte`, parsing the JSON is left to the handler. Fatima passes such a handler to `NewBetaToolFromBytes`, with `schemaBytes` holding her JSON schema, and calls `json.Unmarshal` inside it:

```go
rawTool, err := toolrunner.NewBetaToolFromBytes(
	"process_data",
	"Process raw JSON data",
	schemaBytes,
	func(ctx context.Context, input json.RawMessage) (anthropic.BetaToolResultBlockParamContentUnion, error) {
		// Parse the JSON yourself
		var data map[string]any
		json.Unmarshal(input, &data)
		// ...
	},
)
```

The handler's return types are the same as for a struct input.